**Export activity types in the Compliance API**

`audit_log_export_started` is the Claude Compliance API activity type recording that an audit log export was initiated. `audit_log_export_accessed` records that the audit log export file was accessed or downloaded via signed URL. A third type, `ccr_agent_proxy_network_events_listed`, concerns a different export: it records that a Claude Code network activity export was accessed for the given hour. All three are listed by `GET /v1/compliance/activities`.